**`OrganizationInfo` object (Claude API)**

`OrganizationInfo` is the object returned by the Claude API endpoint `GET /v1/organizations/me`, also called Get Current Organization. It describes the organization associated with the authenticated API key and has three fields: `type`, `id` and `name`. These hold the object type, the ID of the organization and the name of the organization, in that order.

```json
{
  "id": "12345678-1234-5678-1234-567812345678",
  "name": "Organization Name",
  "type": "organization"
}
```